# Calculating how long files last in an EFS bucket

Versioning is enabled on the Amazon S3 bucket that Anthropic's CloudFormation template creates for Enterprise Frontier Safeguards (EFS). An expiring file therefore first becomes a noncurrent version, which expires later. These calculations use the template's defaults.

**A transcript.** `TranscriptsExpiryDays` defaults to "28" (range 1 to 28; keep it unless Anthropic supplies another number). The noncurrent version lasts 3 days, giving 28 + 3 = 31 days. Treat that as nominal: S3 rounds each step up to the next midnight UTC and removes expired files in the background.

**A review case.** `ReviewExpiryDays` defaults to "2555", about 7 years (range 1 to 9999), and covers every object whose name starts with `review-`. The noncurrent version stays the same number of days again: 2555 + 2555 = 5110. Replacing the file restarts the count for the new copy. Deleting all versions removes a file at once.

**A review summary.** It expires after the shorter of the two parameters and spends at most 3 days noncurrent. With defaults, it follows the transcript's 28 days.

**A minimum for `ReviewExpiryDays`.** Ask Anthropic for the time to respond to a case and add at least 8 days, because expiry does not wait for a review to finish. A lower number also reaches existing files and can remove them and their earlier versions.

**Fixed periods.**

| Target | Days |
|---|---|
| Noncurrent versions in `slab/`, `media/`, `safeguards-data/slab/`, `safeguards-data/media/` | 3 |
| Incomplete multipart uploads | 7 |
| Reports in `inventory/`, `safeguards-data/inventory/` | 14 |

Another rule clears expired delete markers. Removing a required rule or adding an expiry rule fails "Test setup", the Claude Console check, or a later check.